# Keeping an Opus application current on Claude Platform on AWS

Seven Claude Opus versions are available on Claude Platform on AWS. From oldest to newest they are 4.5 (`claude-opus-4-5`, deprecated), 4.6 (`claude-opus-4-6`), 4.7 (`claude-opus-4-7`), 4.8 (`claude-opus-4-8`), 5 (`claude-opus-5`), 5.5 (`claude-opus-5-5`) and 5.6 (`claude-opus-5-6`).

A team needs only one calendar to plan upgrades, because the platform follows the first-party Claude API's lifecycle schedule for deprecations and retirements. New models typically reach both on the same day, and each model has the same context-window size on both.

Claude Code can make the code changes. In the project, enter:

```text
/claude-api migrate this project to the latest Claude Opus model
```

An organization with a Zero Data Retention (ZDR) arrangement has one check to make before calling Claude Opus 5.6. That model requires 30-day data retention unless the organization qualifies to use it under ZDR, so the team confirms first that its arrangement applies.

A short Python call then confirms that the newest Opus model responds. The `AnthropicAWS` client (in beta) gets its region from `AWS_REGION` and its workspace from `ANTHROPIC_AWS_WORKSPACE_ID`.

```python
from anthropic import AnthropicAWS

client = AnthropicAWS()

message = client.messages.create(
    model="claude-opus-5-6",
    max_tokens=1024,
    messages=[{"role": "user", "content": "Hello!"}],
)
print(message)
```